**`effort` inside `output_config`**

`effort` is a key of the `output_config` object in a Claude API message request. It takes one of the strings `low`, `medium`, `high`, `xhigh` or `max`. In the TypeScript SDK, `output_config` is passed to `client.messages.create` next to `model` and `messages`, as in this call to Claude Opus 5.6:

```typescript
const response = await client.messages.create({
  model: "claude-opus-5-6",
  max_tokens: 16000,
  output_config: { effort: "high" }, // low | medium | high | xhigh | max
  messages: [{ role: "user", content: "What is 27 * 453?" }],
});
```